A new directory protects the first install's files during a certificate option change on a Claude Enterprise MCP tunnel. Do the second install's work there, so nothing belonging to the first install is overwritten. The second install also needs another install name. Use that name in each step and command for the second install, in place of `mcp-tunnel`, the name that the Helm commands otherwise use.